**Q: We're replacing laptops soon. Is there a way in Claude for Government for staff to bring their Claude Desktop chats and projects to the new machine?**

Yes, through a setting named **Export and import between computers**. With it on, a member exports their Claude Desktop data as a zip file and then imports that file on the new computer. The file holds data such as chats, Cowork tasks, files, projects, and memory.

Two points matter before you plan around it. The setting is off by default, so an administrator has to turn it on first. Also, the exported zip file is not encrypted.